**Where code intelligence plugins run**

Code intelligence plugins, which connect Claude Code to a language server through the Language Server Protocol (LSP), work in terminal sessions. Cloud sessions are the exception: Claude Code doesn't start plugin language servers there. As a result, Claude receives no diagnostics and has no code navigation from these plugins in a cloud session, such as type error reports after an edit or go-to-definition.